**Choosing what to filter on in a Confluence search**

For pages that use a macro, the Confluence Query Language (CQL) field is `macro`; for full-text matching it is `text`. Spaces are matched through `space`, `space.key`, `space.title` and `space.type`. Dates use `created` and `lastmodified`, and the kind of item is set with `type` (`page`/`blogpost`/`comment`/`attachment`/`space`/`user`). On attachments and comments, the containing content's ID is in `content`. The confluence plugin's API reference in Anthropic's claude-tag-plugins repository names the remaining fields as `id`, `title`, `label`, `creator`, `contributor`, `mention`, `watcher`, `favourite`, `parent`, `ancestor` and `container`.